**Who can create and view Claude smart reports**

Smart reports, a Claude Enterprise feature that analyzes how a team uses Claude, are off by default. After a Primary Owner or Owner turns them on, four kinds of users can create and view reports: Primary Owners, Owners, Admins, and members holding a custom role with analytics view access. Delegates with scoped access can create and view reports too, but their reach stops at the groups, departments, or cost centers assigned to them.